Monthly API credits are included with the Claude Max, Ultra, and Team plans. Because they come with the plan and are not purchased, they can't be refunded. They also have a fixed lifetime: the credits expire at the end of each billing cycle, so an unused amount does not last beyond the cycle.